Product photos and prices are read from a connected Shopify or Square store before the owner is asked to supply them when Anthropic's Small Business plugin runs `canva-creator`. Those store connectors are optional. The skill's connected path needs Canva and HubSpot, and without connectors it converts a brief into a calendar, copy and asset briefs that the owner designs and posts by hand. Canva alone opens the connected path of a related skill, which can add HubSpot, Mailchimp, Notion, Shopify or Trello and otherwise produces a calendar, copy and briefs for manual posting: `social-content-engine`.